**Suppose the keys response holds several ECDSA entries and an ML-DSA one. How can I tell which keys are signing new checkpoints right now?**

Read the position within each algorithm. In the `log_keys` array from `GET /v1/compliance/transparency_log/keys`, the first entry of a given `algorithm` is the key that signs new checkpoints for the Access Transparency log. The remaining keys of that algorithm come after it, newest first. Across algorithms, ECDSA keys lead the array and keys of other algorithms follow them. In your example, the first `ecdsa_p256_sha256` entry is the current ECDSA signer, and the first `ml_dsa_65` entry, further down, is the current ML-DSA-65 signer. The array always has at least one entry. The transparency log is a beta feature of the Compliance API.